**What to do when auto mode's classifier is "temporarily unavailable"**

The "temporarily unavailable" message in Claude Code means that the model auto mode uses to classify actions gave no decision. The first step is to retry after a few seconds. Claude sees the same message that you do and usually retries on its own. A transient failure has nothing to do with auto mode eligibility, so there are no settings to change. If the retries keep failing, continue with read-only tasks and return to the blocked action later.